**Questions and answers: round 0 of a Claude cost-reduction search**

These answers apply to an eval-driven search that tries to make a Claude-powered app cheaper at equal or better quality. They assume that an eval exists to measure quality.

*Why run a configuration that nobody has changed?*
Repeating the unchanged configuration shows how far results move on their own. That spread becomes the noise bar, a number stating how large a difference in score or cost has to be before anyone accepts it as real. The number must exist before round 1 starts.

*Do those repeats have any second use?*
Yes. The search includes a model×effort walk, which compares cells, each cell being one model at one effort level. The walk opens with a round-0 diagnostic, and the baseline transcripts already contain its inputs: the share of tokens that are output tokens, and the number of turns per task. Read both while measuring the noise bar.

*We are tuning a generated wiki, not a prompt. Does anything change?*
It does. A fixed prompt is the same text every time, while a built wiki or index is a stochastic generation with its own build variance. Rebuild it with no change as a control, measure that variance, and only then judge an edit.

*Once the baseline is done, can we change the model and the prompt together to save time?*
No. Each round moves exactly one axis and keeps a frozen arm, an arm being one of the configurations under comparison. When two things change at once, neither a win nor a regression can be assigned to a cause.